Acme's rates, not the developer's, apply to the Claude API requests that a developer's back end marks as paid by Acme, and Anthropic bills Acme's organization for them. Other requests for Acme can stay on the developer's bill, unless Anthropic has limited the developer's organization to billing customers, in which case paying for requests itself is ruled out. This is Linked billing, a beta feature, and the document describing how customers are charged is the Linked Billing Beta Terms.